**Can I feed my syllabus to the claude-for-legal outline builder and get a finished outline back?**

No. The `/law-student:outline-builder [subject]` skill in Anthropic's Law Student Plugin won't generate a populated outline from a syllabus alone. It builds or extends an outline in your format by scaffolding it: a topic tree, sub-topic slots, and case placeholders. You fill in the rules from your own notes and casebook, and the skill asks Socratic questions as you go. The plugin's README describes this as a softer form of the rule behind its legal-writing skill, which gives feedback but never rewrites.